**Why would developers need `iam:PassRole` to call Claude in Amazon Bedrock?**

*AWS admin here. A developer requested `iam:PassRole` on a role ARN so they can use Claude. Is that a legitimate setup?*

It is, and it's the recommended one. The request points to the Bedrock service role path, which uses AWS-managed keys and provides the most secure, long-lived access to Claude in Amazon Bedrock. Your part has two steps: provision the Bedrock service role, then grant developers `iam:PassRole` on that service role's ARN. After that, when a developer calls the API, Bedrock assumes the role on their behalf. The Amazon Bedrock documentation for `bedrock-mantle` explains how to associate the role with requests.